**The `reason` field of `PermissionDenied`**

`reason` holds the denial reason that Claude Code passes to a `PermissionDenied` hook after the auto mode classifier denies a tool call. Its text depends on how the denial came about:

- **Classifier verdict:** in most sessions, the matched policy or rule in square brackets, such as `[Destructive or Unwanted Actions]` or `[Irreversible Local Destruction]`. Other forms exist.
- **No verdict:** text beginning with `Auto mode could not evaluate this action and is blocking it for safety`.
- **Classifier model unavailable, or a server check that failed or timed out:** `Classifier unavailable`.